# Message Batches API compatibility with Messages API requests

The Message Batches API takes almost any request that Claude's Messages API takes. The exceptions form a short list, and including any of them in a batched request returns a validation error:

- `stream: true`
- `speed`
- `fallbacks`
- `max_tokens: 0`
- `status` on a `tool_result` block
- the `wait_20261101` tool
- `server_timeout_minutes` (beta)